**Design note: Azure Key Vault behind a self-hosted Managed Agents deployment**

*Context.* Our self-hosted Claude Managed Agents server holds vault credentials, the stored secrets that agents use for outside services. Unless configured otherwise, it puts those secrets in its own database. We want them in Azure Key Vault, so we add a `secret_store` section to the settings file. From then on, each newly created credential's secret is written to the key vault under our reserved prefix, and the database holds just a reference to it.

*Configuration.*

```yaml
secret_store:
  type: azure_key_vault
  vault_url: https://my-vault.vault.azure.net
  prefix: cma-server-prod--
```

*Decision: a dedicated key vault.* The general rule is one server identity confined to the prefix. An Azure role can't be scoped that way, because it applies to an entire key vault. The deployment therefore gets a key vault of its own, and that key vault must use Azure role-based access control.

*Role setup.* The release archive ships `iam/azure-key-vault-role.json`. We substitute our value for `SUBSCRIPTION_ID`, create a custom role from the file, and assign that role on the key vault to the identity under which the server runs.

*Authentication.* The server signs in through Microsoft Entra ID, as it does for Microsoft Foundry. AWS and Google Cloud deployments follow a parallel pattern, authenticating to their secret managers as they do for inference.

*Acceptance check.* We run `cma-server validate-store` against this key vault before depending on it. Without starting the server, the command creates a test secret under the prefix, reads it and removes it. We accept the setup when the output ends with a `pass` line and the exit code is `0`, and we repeat the run after any policy change.